What keeps a platform's EFS end customers apart from its own traffic and from customers without EFS? The answer depends on where Claude runs. For Enterprise Frontier Safeguards (EFS, in beta) on Claude Platform, the dividing unit is a workspace. For Claude Models on Google Cloud (Google managed), a platform dedicates one place to EFS end customers and sends other traffic elsewhere, and that place is its Google Cloud project. On the models that EFS covers, that project refuses requests without an active user profile.